Mei is a solutions architect advising two clients, one that buys through Microsoft and one that buys through Google Cloud. Both ask where they can get Anthropic's new tools for building agents.

At the general availability announcement, Anthropic said four things were available on the Claude Platform: the computer use tool, which operates software from screenshots; the browser use tool, which works in web applications; the Skills API, for uploading and versioning skills; and the Files API, for storing the documents an agent reads and writes. The Skills API and the Files API were also available through Microsoft Foundry. Anthropic said the updated computer use and browser use tools were coming soon to Google Cloud's Vertex AI. Mei can tell her Google Cloud client that those two updated tools were announced as upcoming there, not yet available at that time.